# Worked Example: A Text Banner on a Zoom Camera Feed

A presenter wants the words "Q&A Time" across the lower part of their video. Camera mode in the Zoom Apps SDK Layers API overlays the user's own camera feed. The code follows the Layers API reference in the partner-built Zoom plugin from Anthropic's knowledge-work-plugins repository.

**Step 1: start camera mode and draw the webview.** `drawWebView` positions the app's OSR (Off-Screen Rendering) webview within the Layers canvas. It takes `x` and `y` (default `0`), `width` and `height` (default: the full rendering size) and `zIndex` (default `1`). A full-screen version reads its size from the config result:

```javascript
const config = await zoomSdk.config({ /* ... */ });
await zoomSdk.runRenderingContext({ view: 'camera' });

await zoomSdk.drawWebView({
  x: 0,
  y: 0,
  width: config.media.renderTarget.width,   // Default: 1280
  height: config.media.renderTarget.height,  // Default: 720
  zIndex: 2
});
```

**Step 2: use the bottom third instead.** The origin (0, 0) is the top-left corner, X increases rightward and Y increases downward, so on a 720-pixel-high target the lower third begins at `y: 480`. Values may be written as `"Npx"`, `"N%"` or a raw number.

```javascript
await zoomSdk.drawWebView({ x: 0, y: 480, width: 1280, height: 240, zIndex: 2 });
```

**Step 3: send the text.** The sidebar app and the camera app run as separate instances. The sidebar posts a message, and the camera instance listens for it. No `connect()` call is needed, because `postMessage` works between instances of the same app.

```javascript
// Sidebar instance
zoomSdk.postMessage({ command: 'update-overlay', text: 'Q&A Time' });

// Camera instance
zoomSdk.addEventListener('onMessage', (eventInfo) => {
  if (eventInfo.command === 'update-overlay') {
    document.getElementById('overlay-text').textContent = eventInfo.text;
  }
});
```